HistoPLUS is the agent that the Owkin connector for Claude currently powers. Owkin's listing on the Claude marketplace describes what it does: HistoPLUS transforms H&E slides into "granular, queryable insights". The slides that it works on come from the TCGA database. The connector itself is offered as a way to interact with AI agents built for biology.